A guess, last meeting's brief, and general familiarity with a fund manager are all ruled out as origins for figures in an advisor's alternative-investments review. Only three origins count: what an alts platform read returns, a fund's own document, or the advisor. The rule covers fund names as well as commitments, net asset values, calls, distributions and performance metrics, and the platforms in question are iCapital, Addepar and CAIS. It is an instruction to Claude in `/alts-brief`, a skill in Anthropic's Claude for Financial Advisors plugin.